Explicit cache breakpoints are a way to enable prompt caching in the Claude Messages API by placing `cache_control` directly on individual content blocks. A breakpoint marks the block at which a cached prompt prefix ends. Setting breakpoints by hand gives fine-grained control over exactly what gets cached, whereas automatic caching uses one top-level field and lets the system select the last cacheable block.